"What has to be in place before we let an agent into the build system?" asks an engineering director drafting next quarter's plan. Anthropic's AI-native SDLC playbook (August 21, 2026) names two prerequisites for its CI/CD play: Claude in the PR review loop, and hooks as approval gates, meaning scripts that run before Claude acts and can allow, ask or block. The gates must exist before automation accelerates anything through them.

The infrastructure list has four items:

- A CI platform with `claude-code-action` installed, or any runner that can call `claude -p`.
- Model access through the API, or through Bedrock, Foundry or Vertex where traffic must stay on the organization's cloud agreement.
- MCP servers for the deployment targets.
- A sandbox profile for agent jobs with no standing production credentials.